Reading the transcript of his school-timetabling agent, Ibrahim found his server's full directory name in the conversation. His code had blocked a bad note path from Claude, then passed along an error message that spelled out where the files really lived.

The agent uses the Claude API's memory tool, which lets Claude keep notes under labels like `/memories/rules.md` while Ibrahim's code stores them wherever he chooses. Blocking the command was right, but the reply needs two things. First, the error goes back to Claude in a `tool_result`, the block that reports a tool request's outcome, with `is_error` set to true. Second, the message names only the path that Claude sent. If Claude sent `/memories/../../secrets.env`, that is the one path the error mentions, so the real location of his files never appears in the conversation.